Because scans run continuously as commits land, a new vulnerability can be reported at any time, and a team may want that news to reach Slack, Jira or another system it already uses. Claude Security, in beta on Enterprise plans, can send an event for each new finding to such a destination. Set this up by creating a webhook under Claude Security settings.